When reviewing whether an IAM policy permits rate limit increase requests on Claude Platform on AWS, look at the resource as well as the action. `aws-external-anthropic:ListAccountRateLimitIncreaseRequests` and `aws-external-anthropic:CreateAccountRateLimitIncreaseRequest` must each be allowed by a statement with `"Resource": "*"`. Wildcards such as `List*` and `Create*` match the names but grant nothing here if the statement targets workspace ARNs. Every policy, AWS managed or not, needs this reading, except `AnthropicFullAccess`, the managed policy that grants both actions.